**Q: My `/deep-research` report in Claude Code marks a few claims "unverified." I take it those turned out to be false?**

No, unverified and refuted are separate outcomes. `/deep-research` is the workflow bundled with Claude Code that searches the web, cross-checks sources, and returns a cited report. Claims that didn't survive cross-checking are filtered out before you see the report.

A claim is listed as unverified when the verifier agents couldn't check it, for example after a rate limit or an API error. The workflow doesn't count such a claim as refuted. The label tells you that the check didn't get done, and it isn't a finding that the claim is wrong.